**How Claude prompt cache keys are generated and scoped**

Prompt cache keys on the Claude API come from a cryptographic hash of the prompt up to the cache control point, the position marked by `cache_control`. Since the key depends on that content, a given cache is reachable only by requests with identical prompts. Matching text is not sufficient across account boundaries, however. Caches are never shared between organizations, and some platforms also isolate them between workspaces inside one organization.